**Comparison: outbound API calls and inbound webhooks in a Zoom integration**

The guide "Server-to-Server OAuth With Webhooks," part of the partner-built Zoom plugin in Anthropic's knowledge-work-plugins repository, treats Zoom REST API calls and webhook ingestion as separate authentication planes. Traffic flows in opposite directions on the two planes, and each is authenticated in its own way. S2S stands for Server-to-Server.

| | REST API calls | Webhook ingestion |
|---|---|---|
| Who calls | Your backend calls Zoom | Zoom calls your endpoint |
| Authentication | S2S access token, minted with `account_credentials` | Webhook secrets/signatures |
| Skills | zoom-rest-api (order 1), zoom-oauth (order 2) | zoom-webhooks (order 3) |

On the outbound side, the backend holds an S2S access token and uses it for server-side API calls. The zoom-rest-api skill covers making those calls, and the zoom-oauth skill covers minting the token correctly.

Inbound traffic does not involve that token. The guide puts the point in bold: "Webhooks do not "use" your S2S token". Events are pushed to the developer's endpoint, and the zoom-webhooks skill covers receiving them, handling URL validation and verifying signatures.

The inbound plane also carries hard requirements. According to the guide, the endpoint must be a public HTTPS endpoint, it must handle `endpoint.url_validation`, and it must verify request signatures and/or follow Zoom's verification guidance.